A chess coaching app reviews a game over many exchanges, and its developer wants Claude's earlier analysis to remain in view when the student asks about a later move. He needs to know which models hold on to that reasoning without extra setup.

On the Claude API, reasoning arrives in thinking blocks. When the app sends those blocks back, these models keep thinking from all earlier turns by default:

- Claude Fable 5.2, 5.1 and 5
- Claude Mythos 5.2, 5.1 and 5, and Claude Mythos Preview
- Claude Opus 5.6, 5.5, 5, 4.8, 4.7, 4.6 and 4.5
- Claude Sonnet 5.6, 5.5, 5 and 4.6
- Claude Haiku 5.5

With any of them, he returns the thinking blocks along with the rest of the history, and the blocks stay in the context as the review continues.